Computer use (desktop control) on Claude Sonnet 5.5 follows these rules for each tool type:

- `computer_toolset_20260801`, the computer toolset, is the only form that the Claude API and Google Cloud accept.
- `computer_20251124` returns a 400 on those two platforms, while Amazon Bedrock still accepts it.
- `computer_20250124` is accepted nowhere, Amazon Bedrock included.

A request to this model on the Claude API or Google Cloud therefore declares `{"type": "computer_toolset_20260801"}` in `tools`.